**Edit and Write tools and the default `max_buffer_size`**

Edit and Write are the tools Claude uses to change text files, and in the Python Claude Agent SDK their messages count against `max_buffer_size`, the cap on the length of one message from Claude Code. The default cap is 1,048,576 characters. Edit and Write messages can reach it on a file well under 1 MB; whether they do depends on how much of the file changes. When a message goes over, the SDK raises `CLIJSONDecodeError`.